So far, the research helper for a craft brewery's purchasing desk has a model and a careful system prompt, and it can do nothing but talk. Its developer has started sketching a list of helper functions to write by hand so the agent can do real work.

Before writing any of them, the developer should look at the Tools field in the Claude Console agent builder for Claude Managed Agents, a beta feature. That field extends an agent's capabilities in two ways. One is a pre-built agent toolset, which comes ready-made. The other is MCP tools, the tools offered by MCP servers; remote MCP servers are added to the agent by URL in the same builder. After choosing tools, the developer can start a test session in Console to check that the selection produces the expected behavior.